Users of a music-licensing research tool built on the Messages API start a long agent task and then stare at a spinner, unsure whether anything is happening. When the result arrives, they ask how Claude reached it.

These are the two visibility reasons to adjust thinking, which is the reasoning Claude does before answering: wanting to see how Claude arrived at an answer, and running long agent tasks where users can't tell what's going on. By default the response leaves out the thinking text, so the app has nothing to show.

For the first need, a Python request can pass `thinking={"type": "adaptive", "display": "summarized"}`, which fills each thinking block with a readable summary at the same cost. On Claude Opus 5.6 and Claude Sonnet 5.6, a streamed summary arrives after the reasoning ends. For a short status line while Claude thinks, thinking titles fit.